Keeping rare cell populations while still catching empty droplets, debris and other extreme outliers calls for very permissive bounds in single-cell RNA-seq filtering. Total counts per cell are typically right-skewed, so they are log-transformed first, and the number of genes per cell is log-transformed as well. Filtering on genes tells the most when it is paired with filtering on counts. For both metrics, the scverse guidelines in the single-cell-rna-qc skill of Anthropic's bio-research plugin set the cutoff at 5 MADs, where MAD is the Median Absolute Deviation.